**Troubleshooting: wrong arithmetic after reducing Claude's adaptive thinking**

*Symptom.* An application on the Claude API uses adaptive thinking, in which Claude decides for each request whether and how long to reason. After the team pushed for faster, shorter answers, some calculations came back wrong.

*Check the effort level.* Effort is the setting that governs how readily and how deeply Claude thinks. At `low`, Claude thinks as little as it can and drops thinking where speed counts most. At `medium`, it thinks moderately and may pass over routine questions without reasoning.

*Check the prompts.* Look for wording that discourages thinking. In a system prompt, where it affects all turns, it may read:

```text
Thinking adds latency and should only be used when it will meaningfully improve answer quality, typically for problems that require multistep reasoning. When in doubt, respond directly.
```

A single user message may instead end with `Answer directly without deliberating.`

*If the model is Claude Opus 5.6.* When the request asks for nothing but a number and effort is `low` or `medium`, Claude Opus 5.6 now and then skips steps and arrives at a wrong result. The fix is to have the model work out its calculations.

*If the model is Claude Sonnet 5.6.* Requesting a direct answer can introduce errors in calculations that take several steps. The way to lower thinking on Claude Sonnet 5.6 is to open the conversation with the system prompt text given in that model's prompting guide.

*If one calculation needs extra care.* Append `Please think hard before responding.` to that user message. It steers that turn and keeps the cached prompt intact.